The developer of a watchOS 27 fitness coach reads about an experimental Claude API capability that is enabled by adding a special value to the request. She looks through the Swift types for an opt-in setting and comes up empty.

Those opt-in values are beta headers, and they are not available through Claude for Foundation Models, the Swift package that offers Claude as a server-side model in Apple's Foundation Models framework. The package surfaces only the Messages API capabilities that Apple's provider protocol can express, and beta headers have no representation in it. The package being in beta itself doesn't change this.

The `headers` argument of `.proxied(headers:)` serves another purpose: those headers go out on every request so that the developer's own proxy can authorize the caller. For direct Messages API access, Anthropic offers Client SDKs in other languages.